A property manager's agent, built with the TypeScript Agent SDK, runs in `auto` permission mode. The developer marked the in-process MCP tool `cancel_viewing` with `permission_policy: "always_ask"`, yet some cancellations go through without his `canUseTool` approval callback firing.

In `auto` mode, the auto mode classifier reviews a call to an `always_ask` tool and can allow it before it reaches the callback. To make Claude's calls reach the callback, he sets `destructiveHint: true` in the tool's annotations:

```typescript
const cancelViewing = tool(
  "cancel_viewing",
  "Cancel a viewing by ID",
  { id: z.string() },
  async ({ id }) => ({ content: [{ type: "text", text: `Cancelled ${id}` }] }),
  { annotations: { destructiveHint: true } }
);
```

The value must be explicit, because Claude Code reads an unset `destructiveHint` as `false` for `always_ask` calls. The policy list requires Agent SDK v0.3.301 and Claude Code v2.1.301 or later.